A brewery's batch-planning assistant needs Claude to compute ingredient quantities by running real code, look up stock through the brewery's own functions, and reason harder on tricky schedules. The developer had started sketching a container service on AWS to execute the model's code.

On Claude Platform on AWS that service isn't needed: the code execution tool runs code in Anthropic's managed sandbox. For the stock lookups, all tool use capabilities are available.

For reasoning, adaptive thinking and the effort parameter work with the same parameters as on the first-party Claude API. Extended thinking does too, but only on the models that support it, so the developer should confirm support for the chosen model before relying on it. The platform uses Claude API endpoints directly, which gives it feature parity with the first-party API except for its documented feature limitations.